While testing a bike-shop repair-estimate tool, a developer pastes a hand-typed return URL into a fresh browser, and the back end happily starts processing it. The handler accepts whatever arrives.

For Linked billing, the Claude Platform OAuth beta for customer-paid Claude API usage, the callback from `auth.claude.com` has to pass two checks. Its `state` must equal the value that you stored before redirecting, which shows that the same browser returned. Its `iss` must be `https://identity.anthropic.com/users`, which shows that Claude sent it. If either is missing or different, stop. Then test for `error`: a callback carrying that parameter instead of a code means that no connection exists. In Python:

```python
import secrets


def check_callback(params: dict[str, str], state: str) -> None:
    if not secrets.compare_digest(params.get("state", "").encode(), state.encode()):
        raise ValueError("state does not match")
    if params.get("iss") != "https://identity.anthropic.com/users":
        raise ValueError("iss does not match")
    if "error" in params:
        raise PermissionError(params["error"])
```